**Support reply: "Can we run the SDK browser toolset outside the Claude API?"**

Hello,

You asked whether your prototype, which uses the browser toolset in Anthropic's Python SDK, can move to Microsoft Foundry, and whether it can keep `claude-sonnet-5-5`. Both the platform and the model are on the supported lists.

Platform support for the browser and computer toolsets, the SDK classes that let Claude work in a web browser or on a desktop, covers these entries:

- Claude API
- Amazon Bedrock
- Claude Platform on AWS
- Claude Models on Google Cloud (Anthropic managed)
- Claude Models on Google Cloud (Google managed)
- Microsoft Foundry

The status is beta on all six.

Your prototype creates its client with `Anthropic()`, and that client calls the Claude API. The TypeScript equivalent, `new Anthropic()`, does the same. For Microsoft Foundry, or any other platform above, create that platform's SDK client instead.

In case you compare models later, the toolsets support these fourteen:

| Family | Model IDs |
|---|---|
| Opus | `claude-opus-5-6`, `claude-opus-5-5`, `claude-opus-5`, `claude-opus-4-8` |
| Sonnet | `claude-sonnet-5-6`, `claude-sonnet-5-5`, `claude-sonnet-5` |
| Haiku | `claude-haiku-5-5` |
| Fable | `claude-fable-5-2`, `claude-fable-5-1`, `claude-fable-5` |
| Mythos | `claude-mythos-5-2`, `claude-mythos-5-1`, `claude-mythos-5` |

You also mentioned a later desktop project. The same platform and model lists apply to the computer toolset, which is available in beta in the Python and TypeScript SDKs.

Regards,
Developer support